Before any feedback can be written, the reviewer needs the design itself, and there are three ways to get it. A Figma URL means pulling the design from Figma, a referenced file means reading it, and having neither means asking the user to describe or share what they made. Claude receives these instructions from the design-critique skill in Anthropic's Design plugin, published in the GitHub repository anthropics/knowledge-work-plugins.